**A coworker told me that switching models always gets you past a usage limit in Claude Code. I tried it and I'm still blocked. Why?**

That trick works for only two of the four subscription limits, so check which one your message names. The session limit and the weekly limit are shared across all models. If you see `You've hit your session limit` or `You've hit your weekly limit`, changing models doesn't restore access.

The Opus limit and the Sonnet limit each apply only to requests to that model family. For `You've hit your Opus limit` or `You've hit your Sonnet limit`, run `/model` and choose a model outside the named family to keep working. Expect the next request to re-read the whole conversation with no prompt cache hits.